"Submitted" is a defined word in the claude-tag-plugins Individual Contributor License Agreement v2.2. It means any form of electronic, verbal, or written communication sent to Anthropic or its representatives. This includes, without being limited to, communication on electronic mailing lists, source code control systems, and issue tracking systems managed by or on behalf of Anthropic for discussing and improving the Work, meaning the products Anthropic owns or manages. Communication conspicuously marked or otherwise designated in writing as "Not a Contribution" is excluded.